Availability of async tools in Claude Managed Agents, which let an agent work while its tool calls run, is beta on three platforms: the Claude API, Claude Platform on AWS, and Claude Models on Google Cloud (Anthropic managed). The supported models are:

- Claude Fable 5.2, 5.1 and 5
- Claude Mythos 5.2, 5.1 and 5
- Claude Opus 5.6, 5.5, 5 and 4.8
- Claude Sonnet 5.6, 5.5 and 5
- Claude Haiku 5.5

Claude Platform on AWS does not list the Claude Mythos models.